Reserve prices at a cattle-feed cooperative start at 100, so the integer field for price carries `minimum: 100` in the schema the developer wrote. A colleague notices that the rule seems to be missing from what Claude gets and asks whether it was lost.

It was moved. Claude's structured outputs feature doesn't support `minimum`, so most SDK helpers send a simplified schema: the field goes out as a plain integer, and its description gains the text `{minimum: 100}`. The written schema and the received schema are two different things.

Enforcement then depends on the helper. One that validates responses compares Claude's reply with the original schema in the developer's own code, where `minimum: 100` still applies. A helper that doesn't validate responses skips that step. None of this rewriting occurs in the Java SDK, which rejects unsupported constraints during local schema validation.